**Q: I'd like admins to see more MCP tools than regular users do. That's progressive disclosure, so the working group with that name handles it, right?**

Despite the name, it doesn't. Organizing primitives and disclosing them to clients according to privilege level is what the MCP Progressive Disclosure Working Group calls "organization for security." The group acknowledges that this is an important problem, but places it beyond its mandate. Its focus is on other troubles with long flat lists of Model Context Protocol primitives (Tools, Resources, Prompts, Tasks): overloading a language model's context, spending too many tokens, and making primitives hard for developers to manage. A proposal about showing different tools to different privilege levels falls outside what this working group takes on.